# Tracing an invalid thinking block back to your code

The Claude API's "bound to a different conversation" error can tell you what changed ahead of a thinking block, but you still have to find the place in your code responsible for it. For integrations that use preserved-thinking models, `claude-opus-5-6` for instance, you can search by hand or have Claude Code help. Two commands are involved, in order. Run `claude update`, and afterward, working in Claude Code within the repository that holds the code, enter `/claude-api preserved-thinking-migration`.